**Q: I like keeping everything tidy, so I declared my `submitPrompt($, text)` retry helper inside `register` next to my hooks. Now my Claude Code mod fails validation. Why?**

Validation of a Claude Code mod refuses `$`, the mods API object, when it is passed to a function declared inside `register`. Your helper takes `$` as an argument, so move it above `register`, together with the `pendingText` variable that holds the refused or dropped prompt text. The `turn.complete` hook that does the retrying stays inside `register`.

```javascript
// Above register
let pendingText = null
async function submitPrompt($, text) {
  // call $.prompt.submit({ text }); on refusal or drop, set pendingText = text
}

// Inside register
on('turn.complete', async ($, e, next) => {
  if (pendingText !== null) {
    const text = pendingText
    pendingText = null
    submitPrompt($, text)
  }
  return next(e)
})
```